Finding which vulnerability chains are actually viable in a given environment is a job that one Claude Marketplace product assigns to Claude Mythos. The model takes the customer's vulnerability scan data and applies adversarial reasoning against it. For every chain discovered, the customer gets evidence plus a fix to break it. Tenable Hexa AI is the product that offers this.